**Installing from the institute's own package server**

A research institute keeps its own copy of Python and conda packages on a server called `pkgs.lab.internal`, and its IT administrator wants Claude to install from there on staff computers.

Claude Science in Claude supports a package mirror like this one. In the virtual machine on your own computer, Claude can install Python and conda packages from your organization's mirror with Claude desktop app version 19.9903.1 or later. A mirror whose name ends in `.lan`, `.internal`, `.local`, or `.home.arpa`, or points to a private network address, needs version 19.28495 or later, so that is the version she should roll out.

HIPAA organizations are an exception: Claude doesn't use the mirror in the virtual machine there. With **Domain allowlist** set to **Package managers only**, packages in that virtual machine come from public sites such as PyPI.